**Can my Claude Code plugin manifest point at `../shared/skills`? And what happens if a folder I list doesn't exist yet?**

`claude plugin validate` flags both cases, each with its own message.

A component path that escapes the plugin directory produces `Path contains ".." which could be a path traversal attempt: <path>`. Use paths that stay inside the plugin root, so `../shared/skills` has to go.

A component path that doesn't exist produces `Path not found: <path>. The runtime loader will report this as a load failure.` Either correct the path in the manifest or create the missing directory. As the message says, the problem also shows up as a load failure at runtime, so fix it before you ship.